**My understanding is that how threatening the letter sounds depends on the enforcement posture we configured for ip-legal. Correct?**

Correct. The cease-desist skill in the ip-legal plugin of Anthropic's claude-for-legal repository matches a cease-and-desist letter's consequence language to the enforcement posture, a setting in the plugin's practice profile with three values.

Under an aggressive posture, the letter threatens specific relief: an injunction, statutory damages under 15 U.S.C. §1117 / 17 U.S.C. §504, and attorneys' fees. A measured posture uses "we reserve all rights." With a conservative posture, the wording softens to "we'd like to discuss before considering further steps."